**Extended thinking: status on the Claude 4.6 models**

Extended thinking, the Claude API mode selected by setting `thinking.type` to `"enabled"` and sized with `budget_tokens`, carries a deprecated status on Claude Opus 4.6 and Claude Sonnet 4.6. Deprecated here does not mean broken. Both models still accept the request and answer it. Requests to either model should nevertheless move to adaptive thinking, in which `thinking.type` is `"adaptive"` and `output_config.effort` governs depth. The tolerance ends with the 4.6 generation, since Claude 4.7 and later models answer `"enabled"` with a 400 error.